**With the Learning Output Style plugin on, Claude Code still hands me the whole solution and just explains it afterward, right?**

No. The Learning Output Style plugin for Claude Code changes who writes some of the code. It turns on a learning mode in which Claude stops at meaningful decision points and asks you to write 5-10 lines yourself, rather than giving you a complete solution. Each request is small, a short piece of code at a place where a real choice has to be made. If you expected a finished answer with commentary attached, you will find pauses in the session where the next few lines come from you.